**Is enabling retention the only way past the retention error?**

*The message says data retention must be enabled, so I assume our zero data retention setup has to go if we want a working Claude API call. Correct?*

No. The 400 `invalid_request_error` appears because the model you called requires 30-day data retention and your legacy zero data retention (Legacy ZDR) arrangement doesn't cover it. You can stay on zero data retention in other ways. The first is to switch to a model that doesn't require data retention, such as Claude Opus 5.5. The second is to use Enterprise Frontier Safeguards, which is an option only if your organization qualifies for it. When the model in question is Claude Opus 5.6, you can also check whether your organization can become eligible under Legacy ZDR.